A backend developer named Tomás handles failed Claude requests by turning each exception into a string and searching it for keywords. One reworded message is enough to send a failure down the wrong branch.

The Anthropic Python SDK gave him structured alternatives in version 2.5.0, released on 2026-11-04. That release added error classes for HTTP statuses and for API error codes, so a handler can catch a class instead of matching text. It also added three fields on the `APIStatusError` exception: `error_code`, `details` and `api_message`. Error details types and new error type values arrived in the same release. On 2.5.0 or later, Tomás can read the fields from a caught `APIStatusError`:

```python
def log_failure(err):  # err is an APIStatusError
    print(err.error_code)
    print(err.details)
    print(err.api_message)
```